**Q: I ran Claude Code with `--strict-mcp-config`, yet an MCP server I passed inline in `--agents` still loaded. Shouldn't strict mode have blocked it?**

This is expected. Servers supplied inline through `--agents`, or through the SDK `agents` option, count as explicit caller input, so `--strict-mcp-config` doesn't filter them. The flag does cover servers declared in subagent frontmatter otherwise. Restrictions from managed settings work differently: they reach every subagent regardless of how it is defined, which includes subagents passed with `--agents` or the SDK `agents` option. When such a restriction blocks a server, Claude Code skips that server and shows a warning naming it.